A VP of engineering at a large enterprise is preparing to let AI into her organization's development process. Her teams work under architectural standards and internal rules, and she wants to hear why a company building on Claude considers it suited to that setting.

Qodo, which uses Claude to review, test and validate code, gave its view in Anthropic's customer story. Avishay Bikowsky, Product Manager at Qodo, said that "Claude's ability to reason deeply and respect organizational constraints makes it a strong foundation for enterprise-grade development." He named two qualities, deep reasoning and respect for an organization's constraints. The remark appears where the story describes Qodo's future plans, which included using Claude for continuous validation of architectural patterns and automated refactoring at scale.